Preparing a briefing for her department, engineering manager Helen gets stuck on one slide. She can't explain where the AI model ends and the Claude Code product begins, and an engineer's phrase "agentic harness" hasn't helped.

The distinction follows from how Claude Code works. Its agentic loop, the cycle of gathering context, taking action and verifying results, is powered by two components: models that reason and tools that act. Claude Code is the layer around the model. It provides the tools, such as those for reading files and running commands, and it manages the context that the model sees. That surrounding layer is what "agentic harness" refers to.

Helen's slide can therefore have two parts. The Claude model does the reasoning and chooses which tools to use, and Claude Code is the harness that supplies those tools and manages the context.